"The user sent the following message while you were working." is the line that introduces an end user's words when they are relayed to Claude Opus 5.6 in a system message after tool results. The Claude Messages API delivers such text as a `role: "system"` entry in `messages`. If no introduction leads the message, Claude Opus 5.6 might ignore the text, for example a decision or a handoff note. Text that originates in the application has its own opener: "This app received the following while you were working."